More storage volumes than sandboxes show up on the cluster behind a fashion retailer's catalog-photo tagging agent. The team has just reinstalled the sandbox chart of self-hosted Claude Managed Agents, after Google Kubernetes Engine (GKE) removed Agent Sandbox `v1alpha1`.

The extras are leftovers. A sandbox that was deleted before the owner references were updated, which is step 6 of the move to `v1beta1`, leaves its `workspace-<sandbox-name>` volume behind. Removing these volumes is the last step of the reinstall, after the owner references are updated.

Put two listings side by side:

```bash
kubectl -n cma get pvc
kubectl -n cma get sandboxes
```

For each `workspace-<sandbox-name>` volume, look for the sandbox of that name in the second list. When the sandbox is missing, the volume can be deleted. When the sandbox is listed, leave the volume alone. A deleted volume's files are gone permanently.